**Enforce verdicts** is the main control of Inference hooks, the Claude Enterprise feature that holds requests for an AI security server's allow or deny verdict. None of the check switches sends anything while it is off. Switching it off halts all checks and keeps the configuration. A change needs about a minute to reach every Anthropic server, and requests already in flight finish under the old setting. Changes to the check switches and their values take about a minute too.